**Q: So I've joined my Zoom Video SDK session on the web and everything seems connected, but when my teammate turns their camera on, I see nothing. Which event am I supposed to be handling?**

Handle `peer-video-state-change`. The Session Join Pattern in the partner-built Zoom plugin for Claude marks this event as critical for rendering. Its payload carries an `action` and a `userId`. When `action` is `'Start'`, the example calls `stream.attachVideo()` at `VideoQuality.Video_360P` and appends the returned element to that user's container in the DOM. For any other action, it calls `stream.detachVideo()`. The `stream` object comes from `client.getMediaStream()` after joining.

```javascript
client.on('peer-video-state-change', async (payload) => {
  const { action, userId } = payload;
  if (action === 'Start') {
    const element = await stream.attachVideo(userId, VideoQuality.Video_360P);
    document.getElementById(`video-${userId}`)?.appendChild(element);
  } else {
    await stream.detachVideo(userId);
  }
});
```